**I want to log why a request got blocked by Claude Opus 5.6's safety filters. Where does the reason live in the response?**

Two fields carry it. When the safety classifiers of Claude Opus 5.6 decline a request, the Messages API response has `stop_reason: "refusal"`, and `stop_details.category` gives the refusal category. Detect the refusal first, as in this Python example:

```python
response = client.messages.create(...)

if response.stop_reason == "refusal":
    # Handle refusal appropriately
    pass
```

Inside that branch, record the value of `stop_details.category`. The field name varies by SDK language. Java and PHP use `stopDetails.category`, while C# and Go use `StopDetails.Category`.